Claude for PowerPoint, the PowerPoint add-in for Pro, Max, Team, and Enterprise plans, has three uses for which it is not recommended. The first is producing final client deliverables without human review. The second is working on presentations that contain highly sensitive or regulated data without proper controls. The third is replacing the user's own judgment on design and narrative flow.